So that reads run concurrently and still return within the same turn, Claude sends one subagent call per data source in a single response, each set to the foreground:

```
Agent(claude-for-financial-advisors:source-extract)
run_in_background: false
```

Having only one or two connected systems does not change the pattern; each data source still gets its dispatched read. Where two systems could supply the same data, that read is held until the advisor says which is the book of record. This dispatch rule comes from `/pre-meeting`, a skill in Anthropic's Claude for Financial Advisors plugin.